**Is there a type for tool schemas in the Anthropic Python library?**

Our codebase is type-checked, and my tool schemas for the Claude API are plain dictionaries. Does the library offer something better, and do I need it?

**Answer:** The Anthropic Python library provides `ToolParam`. Import it from `anthropic.types` and wrap the schema dictionary in it:

```python
from anthropic.types import ToolParam

get_current_datetime_schema = ToolParam({
    "name": "get_current_datetime",
    "description": "Returns the current date and time formatted according to the specified format",
    # ... rest of schema
})
```

`ToolParam` is not strictly necessary for functionality. Its benefit is better type checking: it prevents type errors when you use the schema with Claude's API and makes your code more robust, which suits a project like yours.